**Several teams at my company run Claude, and I'd like to know where it's deployed and control what it's allowed to do. Is there a partner product for that?**

Cyera Agent Guardian addresses this. As Anthropic describes it, the product inventories Claude deployments, governs permissions before Claude runs, and enforces policy on prompts, files and tool calls. It also helps teams test those controls through red teaming, meaning deliberate attempts to get past them. Cyera Agent Guardian is listed on Claude Marketplace, where teams find partner tools and services for Claude, and was part of the security additions that Anthropic announced on November 4, 2026.